A `claude-opus-5-5` deployment on Claude in Microsoft Foundry rejects `speed: "fast"` with an error. Claude Opus 5.5 does support fast mode, the premium option for higher output tokens per second, but Foundry deployments refuse any `speed` value they do not themselves support, whatever the model can do. The remedy is a deployment of `claude-opus-5-5-fast`, called without a `speed` field.